**Q: Honest question from someone with working code: what do I gain from the MCPToolset style besides extra JSON?**

You gain finer control over tools. In the deprecated `mcp-client-2025-04-04` version of Claude's MCP connector (beta), tool settings sat in `tool_configuration` inside the server definition, with `enabled` and `allowed_tools`. With `mcp-client-2025-11-20`, an MCPToolset object in the `tools` array supports three things: allowlisting tools, denylisting tools, and configuring each tool individually.

An allowlist, for example, disables everything by default and enables named tools in `configs`:

```json
{
  "type": "mcp_toolset",
  "mcp_server_name": "example-mcp",
  "default_config": {"enabled": false},
  "configs": {
    "tool1": {"enabled": true},
    "tool2": {"enabled": true}
  }
}
```

The old version being deprecated is a second reason to move, even though your code runs today.